**`limit` on List Federation Rules**

`limit` is the optional numeric query parameter that sets how many results appear per page when you call List Federation Rules, the beta Claude API endpoint at `GET /v1/organizations/federation_rules`. Its default is 20, its minimum is 1 and its maximum is 100. A request for the largest page looks like this:

```
GET /v1/organizations/federation_rules?limit=100
```

Further results are fetched by passing the response's `next_page` cursor as the `page` parameter.